**Q: Python SDK, finished Claude batch. How do I pull out only the requests that were declined?**

Iterate over the results of the ended batch and test two fields together. A request that a safety classifier declined has the result type `succeeded`, and its message has the stop reason `refusal`.

```python
client = anthropic.Anthropic()
batch_id = os.environ["MESSAGE_BATCH_ID"]

for entry in client.messages.batches.results(batch_id):
    result = entry.result
    if result.type == "succeeded" and result.message.stop_reason == "refusal":
        print(entry.custom_id)
```

Set `MESSAGE_BATCH_ID` to the ID of a Message Batch that has ended. `client.messages.batches.results(batch_id)` gives you an entry for each request, and the `custom_id` on a matching entry tells you which of your requests was refused.